Kenji has just been asked to roll out a plugin policy for Claude Code at a media company. Employees' laptops are enrolled in device management, but many freelancers work on their own machines. He knows there are three ways to get the policy out and needs to pick one.

The policy is called managed settings, and its three delivery mechanisms are server-managed settings (JSON set in claude.ai's Organization settings), MDM policies, and a `managed-settings.json` file on disk.

Server-managed settings are the right choice when two conditions both hold: the company has a Claude for Teams or Enterprise organization on claude.ai, and its devices aren't all under MDM. Kenji's company is on Enterprise and has unenrolled freelancer laptops, so server-managed settings fit. If either condition were false, he would use an MDM policy or the managed settings file. Server-managed settings require an Owner role to set.